An operator who runs a LiteLLM proxy in front of the Claude API can address long-thinking timeouts in the proxy's configuration, leaving client timeouts and the `/chat/completions` route as they are. The timeouts arise because LiteLLM's OpenAI-format routes discard the empty events sent while Claude thinks. In the proxy's configuration file, under `litellm_settings`, the value to use is `15` and the key that takes it is `sse_keepalive_ping_interval_seconds`.